Every item on the team's list of filings needs a verdict by the end of the week, and the search should stay on the relevant documents. You get that narrowing by mentioning two things in the request: the list itself and the folder containing the filings. Here is a Slack prompt that hands the job to Claude Tag, which reads both from the channel's connected tool:

```text
@Claude work through this week's filing list in the shared folder. For each item, find the matching filing, check it against the list's criteria, and post its status and what's missing.
```